**Keeping an agent's prompt cache current**

To keep the prompt cache current across a multi-turn application, such as an agent built on Claude, the cache breakpoint should move forward to the newest message. The Claude API writes context to the cache up to the breakpoint, so its position determines what gets stored. Anthropic gives this advice in its article on agent harness design, and the tool it names for moving the breakpoint is auto-caching.